**Tools in Ironclad Contracts**

Ironclad Contracts, listed in the Claude marketplace, provides six tools that Claude can use:

```
conversational_search
create_obligation
get_obligation
list_obligations
list_obligation_types
update_obligation
```

The first name refers to search. The remaining five refer to contractual obligations tied to Ironclad records. Ironclad's set of Obligation Management tools requires the Obligations add-on and follows the same repository-record permissions as the Ironclad product.